**We run heavy ingestion and lots of simultaneous queries. What does ClickHouse Cloud claim about real-time analytics under that kind of load?**

The Claude Marketplace listing for ClickHouse Cloud makes three claims under its "Real-Time Analytics" heading. On ingestion, it says the fully managed analytical database takes in millions of rows per second. On concurrency, meaning many workloads running at the same time, it says the service can handle "the most heavily concurrent workloads." On speed, it says both are done "without compromising query speed." Those three statements are the listing's own description of the product. Elsewhere, the same listing describes ClickHouse Cloud as offering sub-second query performance at any scale.